**`tool_addition` under the `inline-tools-2026-09-15` beta**

A `tool_addition`, under the Claude API beta `inline-tools-2026-09-15`, can be appended to a conversation carrying a new tool definition. Because it is appended, content ahead of existing `thinking` blocks stays as it was. That suits the preserved-thinking prefix check, which invalidates earlier thinking when a tool definition is edited or a plain tool is added or removed. Introducing the definition this way avoids the breaks reported as `tool_schema_changed` and `tool_set_changed`.